**Q: I'd like to show a table of loaded plugins with version numbers in my app. Can I take `version` straight from the `reloadPlugins()` response?**

Validate it first. In the TypeScript Agent SDK, the `plugins` field of the `reloadPlugins()` response lists each loaded plugin with its `name` and install `path`:

```typescript
plugins: {
  name: string;
  path: string;
  source?: string;
  version?: string;
}[];
```

`version` only repeats what the plugin's manifest declares, so the plugin's author controls the value and you should check it before trusting it. Your table also needs to handle a missing value, because `version` is omitted when the manifest declares none.